**A message telling you to write the full path**

When Claude Code shows a message that says to write the full path, a server's settings may contain an unexpanded variable like `%NAME%`. From release 2.1.359, dated January 5, 2027, such a variable could cause a search-path entry to be skipped or keep the server from starting. This happened in some cases and not in all of them. The change concerned local MCP servers.